**Pauses and forced stops that vanish together**

If a recent pause and a recent forced stop both disappear on a self-hosted Claude Managed Agents server, and agents can work although nobody sent an unpause request, compare timestamps with the server's backups. Anything of these two kinds that was made after a backup is lost when the server goes back to that backup. The event that causes this is a database restore.